A partner evaluating software for his practice wants to judge the vendor's assistant by what it actually says, and he asks whether the demo will be a rewrite.

It is not supposed to be. The CAIS onboarding rules in Anthropic's Claude for Financial Advisors plugin tell Claude to show the example answer in CAISey's words, CAISey being CAIS's assistant. The example, shown once CAIS is connected, is its reply to "What is an interval fund, and how do its repurchase windows work?" Two things are left out of the display: CAISey's list of follow-up topics, and any line about how the information may be used. The answer's bracketed citation numbers stay in place, with the citations and session link given beneath.